Priya administers Claude for a logistics company, and her engineering lead has asked her to connect the company's code host to their Claude organization. Before she starts, she remembers that the company has zero data retention (ZDR) enabled for Claude Code, and she wonders whether that changes the plan.

It does. An organization with ZDR enabled for Claude Code can't link the Claude GitHub App to its Claude organization. The link would normally be made in Organization settings > Git providers, but it won't go through for her company, and no adjustment to roles or app permissions on GitHub makes it work. Priya can tell the engineering lead this up front instead of scheduling setup time. If the company decides it needs the link, the route is to contact its Anthropic account team and discuss the ZDR configuration.